**Q: Tests are a programmer thing. I write marketing copy and my partner is a lawyer, so how would either of us "test" what Claude drafts?**

The idea transfers to any field. The discernment toolkit in Anthropic's Education Report "How people check Claude's work" recommends building tests for the work products you create most often, even if you aren't a software developer.

As a content writer, you can create rubrics for voice, tone, and format. Your partner can define policies and rules for checking generated contract language. In both cases the test is a defined standard that drafts are checked against. You can iterate with Claude to turn that validation test into a reusable skill, which can then be shared with colleagues.